# Budget worksheet: a C# floor-plan reader leaving Claude Opus 4.6 for Claude Fable 5.2

A C# service sends floor-plan images and long instructions through the Messages API and maps returned coordinates onto the originals. Before it switches to `claude-fable-5-2`, each number in its configuration gets a verdict.

| Setting today | Verdict for Claude Fable 5.2 |
|---|---|
| Prompt token counts measured on Claude Opus 4.6 | Recount. The same text can take more tokens. |
| `MaxTokens` | Revisit after the recount. It covers thinking plus response text. |
| Compaction trigger | Revisit after the recount. |
| Token allowance per image | Budget for higher resolution and higher token cost. |
| Coordinate scaling code | Update. |
| `temperature`, `top_p`, `top_k` | Remove. |
| `thinking: {type: "enabled", budget_tokens: N}` | Remove and choose an effort level. |

The recount, image and removal rows apply to any code from Claude Opus 4.6 or earlier. The output limit is `max_tokens` in the API, `MaxTokens` in the C# and Go SDKs, and `maxTokens` in Java and PHP.

The last row replaces a fixed thinking budget with `effort`, the parameter that governs how deeply Claude Fable 5.2 thinks. Adaptive thinking is always on for this model, and its tokens are billed as output. Lowering `effort` reduces thinking. The level should come from a new sweep on the team's own evals.

Capacity is a separate line. Priority Tier works with Claude Opus 4.8 and is unsupported on Claude Fable 5.2. If the organization holds a Priority Tier commitment, it plans capacity for its Claude Fable 5.2 traffic separately.